**My estimate of retained reasoning assumes turns and thinking blocks map one to one. Safe assumption?**

No. On the Claude API, a single assistant conversation turn might include multiple content blocks, for example when Claude uses tools, and it might also include multiple thinking blocks, for example with interleaved thinking. A tally of turns and a tally of thinking blocks can therefore come out different.

Keep that distinction in view when working with `clear_thinking_20251015`, the context editing strategy that manages `thinking` blocks from earlier assistant turns: one earlier turn in a tool-using agent can hold several of them. Context editing is in beta and is enabled with the header `context-management-2025-06-27`.